**Beating an older model's default for about 30% of the cost**

Suppose a coding workload on the Claude Platform runs Claude Opus 4.8 at its default settings and needs to get cheaper without solving fewer tasks. In Anthropic's measurements on 478 SWE-bench Pro problems, one configuration scored higher than that baseline at about 30% of its cost per solved task. It combined a newer model with a reduced level of effort, the setting that trades cost for intelligence: Claude Opus 5 at `low`. The figures come from a single run of each configuration, billed as a customer would be.